Stale deals and slipped deals are two Pipeline flags in the business-pulse skill of Anthropic's Small Business plugin. A stale deal is one with no activity in 7+ days, and `thresholds.md` notes beside it `# TODO: owner may prefer 14 days`. A slipped deal is an open deal whose close date is in the past, and the skill always flags it.